Backend signature claims, time skew and mismatched app credentials are the places to look when a Zoom Meeting SDK Web Client View app returns a 401 or a signature error. That mapping from symptom to cause is one branch of the fast decision tree, step 7 of the Meeting SDK Web Client View 5-Minute Preflight Runbook, which comes with the Zoom plugin in Anthropic's knowledge-work-plugins repository on GitHub.